**Q: Am I right that testing a new model goes more smoothly if our skills are up to date and Claude is already connected to our data?**

Yes, that is what Anthropic's guide "The AI investment firm" says leading firms do. They keep their skills current, skills being the sets of instructions that Claude follows much like an employee would. They also connect Claude to their data providers and internal systems. The purpose is that evals, the scored tests used to compare a newly released model's work with the current model's, run smoothly.